Web connectors and desktop extensions are the two types of connectors, the links that let Claude reach outside tools. Web connectors attach Claude to cloud services, including Google Drive, Gmail, Notion, Slack, Asana, Linear and Stripe. Desktop extensions run locally on the user's computer through the Claude Desktop app, where they give Claude access to local files and native applications.